How often should an application create its agent in Claude Managed Agents (beta)? Once. An agent keeps existing after the call that made it, so later work only has to name it. A team that can't use the recommended `ant apply` file workflow, and must build agents or environments from C#, should run `client.Beta.Agents.Create` and `client.Beta.Environments.Create` in a setup step and record what comes back. The stored `agent.ID` and `environment.ID` are what the rest of the application passes around.